**Recognizing Graph traffic and Claude account sign-in on the wire**

When traffic from Claude's Office add-in is captured on a test machine, Microsoft Graph requests travel straight to `graph.microsoft.com`. Their bearer token comes from `login.microsoftonline.com` and crosses no Anthropic domain. A sign-in with a Claude account has its own signature: the callback at `pivot.claude.ai/auth/callback` is never requested, because this flow uses the OAuth 2.0 device authorization grant and has no redirect. The requests that do appear leave the add-in frame for `claude.ai/v1/oauth/device_authorization` and `claude.ai/v1/oauth/token`.